Setting up a new service, a backend engineer has two blanks in a configuration file: the address that every request to Zoom's quality product should start with, and the link to the machine-readable description of those requests. The Zoom plugin in Anthropic's knowledge-work-plugins repository fills both in its `quality-management.md` reference for the Zoom Quality Management API.

According to that file, the base URL is `https://api.zoom.us/v2`, and the canonical OpenAPI JSON is at https://developers.zoom.us/api-hub/quality-management/methods/endpoints.json. The reference says that it mirrors Zoom's official OpenAPI document, so that JSON is the place to check it against. Each endpoint path in the reference is added to the base URL, so listing interactions looks like this:

```
GET https://api.zoom.us/v2/qm/interactions
```

For authentication details, the reference points to a separate file, `authentication.md`.